What the action is, what approval threshold applies, which statute or charter provision it comes from, and what timing constraint governs it: these four details are what Claude is asked to describe for any corporate approval an acquisition needs before closing. Examples include conversion mechanics, appraisal-rights notice periods, required board resolutions, required stockholder consents and §280G cleansing votes. The instruction is part of the handoff to `closing-checklist` in `diligence-issue-extraction`, from the corporate-legal plugin of Anthropic's claude-for-legal repository.